A mid-conversation switch of top-level effort on the Claude Messages API can invalidate the prompt cache, either entirely or in part. A raw-API probe on a current top-tier model measured the effect. The full prefix was re-billed on 3 of 3 effort switches. Across 9 continuations that kept the same effort, it was re-billed on none. The probe showed full re-billing, but partial invalidation is also possible.